Saving benefits for a later return to Claude carries a risk in one case, because Anthropic gives no guarantee that they will still be there after resubscribing. The time to use them is while the cancelled paid plan is still active, which for Claude Pro, Max, or Ultra means before the current billing period closes. The benefits in question are unused limit resets.